iCapital and CAIS are two of the three alternative-investment platforms read by alts-brief, a skill in Anthropic's Claude for Financial Advisors plugin; the third is Addepar. The skill describes iCapital as "the alts platform book", covering positions, valuations, cash flow and performance metrics that iCapital itself computes. CAIS gets a shorter description: it is the alts platform book for funds held through CAIS. "Alts" is the skill's shorthand for alternative investments such as private equity, private credit, real estate and hedge funds.